**The Beta badge, Beta token and Connect tokens signs on a tunnel page**

A **Beta** badge, a **Beta token**, or the absence of a **Connect tokens** section on a tunnel's page in claude.ai marks a research preview tunnel. Its owner reads "Upgrading from research preview" before deploying a change to a Claude Enterprise MCP tunnel. A new release also needs preparation: begin with "Upgrade to a new release", which verifies and prepares the release and then directs you to the steps that deploy the change.